To get drafts that read as if the sending rep wrote them, each business development rep can have Claude learn how that rep writes. The style is learned per person, so a draft matches the particular rep whose name will be on the message. This suggestion appears among the tips that Anthropic business development rep John Albert gave in August 2026 to teams beginning to use Claude, as part of his advice on giving Claude examples of how a team works.